# Worked example: splitting skills between a repository and a Claude Code plugin

A web team has two Claude Code skills. `release-steps` describes the team's own workflow and refers to folders in its codebase. `accessibility-audit` is general and would work on any frontend. Developers on other teams have asked to use it.

**Sorting the skills.** `release-steps` stays committed in the repository, since that approach works well for project-specific workflows, team coding standards and skills that depend on codebase structure. `accessibility-audit` moves to a plugin. A plugin extends Claude Code with custom functionality meant to be shared across teams and projects, and it is the best vehicle for skills that aren't too project-specific and can serve community members beyond the authoring team.

**Building the plugin.** In the plugin project, the team creates a `skills` directory with a file structure similar to that of the `.claude` directory. Every skill has its own folder holding a `SKILL.md` file:

```
skills/
  accessibility-audit/
    SKILL.md
```

**Distributing it.** Once the plugin is in a marketplace, other users can discover it and install it into Claude Code themselves.

**Checking for restrictions.** The company's administrators have set `strictKnownMarketplaces` in managed settings, which limits the marketplaces that people can add and install plugins from:

```json
"strictKnownMarketplaces": [
  { "source": "github", "repo": "acme-corp/approved-plugins" },
  { "source": "url", "url": "https://plugins.example.com/marketplace.json" }
]
```

To reach colleagues covered by this setting, the team distributes through one of those two marketplaces. The second entry is a `url` entry rather than the `npm` entry seen in one sample of this list, because that `npm` entry matches nothing.